A Microsoft Foundry user who wants to introduce a system instruction several turns into a Messages API conversation, and who also wants Fable or Mythos models, has thirteen choices under one hosting option. They are Claude Haiku 5.5, Claude Sonnet 5.5 and 5.6, Claude Opus 4.8, 5, 5.5 and 5.6, Claude Mythos 5, 5.1 and 5.2, and Claude Fable 5, 5.1 and 5.2. That option is Microsoft Foundry (hosted on Anthropic), which lists mid-conversation system messages for the Messages API and shows no Managed Agents entry.